**Canopy build plan: input styling**

The Canopy build plan is the file `prompts/canopy/BUILD_PLAN.md` in Anthropic's `riv2025-long-horizon-coding-agent-demo` repository, which was built for the AWS re:Invent 2025 demo and is now archived. It describes Canopy, a JIRA-like project management app, and fixes component styling down to exact values. Its entry for inputs shows the level of detail: a single-line height of 36px, padding of 8px 12px, a 1px solid #E5E1DB border and a 6px border radius. On focus, the border changes to #D4A373 and gains a 2px ring, written as "ring 2px #D4A373/20".